Claude in Microsoft Foundry is the offering that brings Claude models to Azure customers. Launched on November 18, 2025, it uses Azure billing and OAuth authentication. Developers get the full Messages API through it, including extended thinking, prompt caching in both the 5-minute and 1-hour durations, PDF support, the Files API, Agent Skills, and tool use.